**Default visibility choice for Claude Enterprise: match the data policy, Compliance API on**

"Match your existing data policy, Compliance API on" is the default visibility choice for a Claude Enterprise rollout. Retention is set to whatever the company's data-governance policy already says for this class of content. The Compliance API, the record of conversation content plus audit log events, is turned on and routed to the review the company already runs. The choice fits organizations that have such a policy and a security or compliance review process run by a named reviewer. For Claude chat, the Compliance API is generally available on Enterprise plans, excluding Public Sector organizations.